The connector access decision in a Claude Enterprise deployment settles two things for each connector, which is a link that gives Claude access to another application such as a drive, wiki or ticket tracker. The administrator chooses which groups get the connector and at what depth: read-only or read-write, tool by tool, where the connector offers that choice. The decision is a judgment call about risk. One test question guides it for every connector: which group's work needs write access every week?